Suppose an agent in Claude Managed Agents (beta) needs a cloud sandbox with access to package registries and code hosts, while other hosts stay closed until they are listed in `allowed_hosts`. That setup is `limited` networking with `allow_package_managers` turned on. In Python, the call that builds it is `client.beta.environments.create`:

```python
environment = client.beta.environments.create(
    name="python-dev",
    config={
        "type": "cloud",
        "networking": {"type": "limited", "allow_package_managers": True},
    },
)
```

Pick a unique, descriptive value for `name`, as with `python-dev` here, so this environment is distinguishable from your others.